**Claude opens some very long log files with the text editor tool in my agent. Any knob for where the view gets cut off?**

There is one: `max_characters`, an optional parameter that controls the truncation length when viewing large files. It arrived on July 28, 2025 with `text_editor_20250728`, an updated version of the text editor tool. Since the parameter was added in that release, check which version string your agent uses before you set it. Being optional, it can be left out if you don't need to control truncation. The `text_editor_20250728` release also fixed some issues from the previous versions of the tool.